Halfway through writing signature-checking code by hand, a developer at a car-sharing company wonders whether incoming notifications about agent work really need custom verification and a separate JSON decoder. For Claude Managed Agents webhooks, the Anthropic Go SDK covers both with one method. `client.Beta.Webhooks.Unwrap` receives the raw request body and the request headers, verifies the signature with `ANTHROPIC_WEBHOOK_SIGNING_KEY`, and parses the payload.

```go
rawBody, err := io.ReadAll(r.Body)
if err != nil {
    http.Error(w, "unreadable body", http.StatusBadRequest)
    return
}

event, err := client.Beta.Webhooks.Unwrap(rawBody, r.Header)
if err != nil {
    http.Error(w, "rejected", http.StatusBadRequest)
    return
}
log.Println(event.Data.Type)
```

The first argument is the raw body and the second is `r.Header`. Two values come back, the parsed event and an error, and this handler stops before using the event when the error is not nil.